After a 400 error about `transcripts_storage`, a brewery's engineer assumes the other half of her request went through. She had named a bucket in both `safeguards_storage` and `transcripts_storage` for a quality-log assistant's workspace.

Neither was attached. When the Claude Admin API's attach request for External Storage (customer-owned storage, Enterprise Frontier Safeguards beta) refuses the bucket in `transcripts_storage`, the failed check changes nothing, including the `safeguards_storage` sent alongside it.

The error determines what follows. If the `check` is `already_registered`, or the error says storage can't be attached for transcripts yet, she contacts her Anthropic account team. The `transcripts_support` check has its own handling, which differs by cloud. For any other check, she fixes what its `message` says and resends. She can also send the request without `transcripts_storage`; if Anthropic accepts it, only `safeguards_storage` is attached.